Lines scroll past, the prompt comes back, and a developer at an escape-room chain can't tell whether the certificate step worked. The goal is to let Claude Enterprise query a booking MCP server on a private host.

In an MCP tunnel on Docker Compose, that step is the setup component, the `setup` service that you run from the deployment directory. One line signals success at the end of its log:

```
init completed successfully
```

The line is the same for the "Setup token" option, where setup creates the certificate authority (CA) and adds it through the tunnel certificate API (beta), and for the "Your own CA" option, where setup reads a CA that you made.

When the line is missing, correct the setup error. With a setup token, also keep the `data/` directory instead of clearing it, and then run the command again.